**Settings that go unset on older Claude Desktop devices**

If a setting ends up unset on some devices after a configuration change, and other settings are turned off as well, those devices may run a Claude Desktop version older than 19.28495.0. In third-party (3P) deployments, that can happen when an administrator adopts a newer key name, for example replacing `coworkVmDiskSizeGB` with `workspaceVmDiskSizeGB` or `coworkEgressAllowedHosts` with `allowedEgressHosts`, too early. The safe order is to bring all devices up to 19.28495.0 or later first and rename the keys afterward.